# The `anthropic_beta_memory_store` resource

The Anthropic Terraform provider, which is in public beta, manages an Anthropic organization and its Claude Managed Agents resources as code. One of its resources is `anthropic_beta_memory_store`, which manages a `memory_store`. A memory store is a named container for agent memories, and its scope is a workspace. An agent reaches a store through a session: when the store is attached to the session via `resources[]`, it is mounted as a directory that the agent can both read and write.

A configuration needs only one argument, `name`. It is a String of 1 to 255 characters, and control characters are not allowed in it. Uniqueness is not enforced, so two stores in the same workspace may carry the same name.

The rest of the schema falls into two groups. Four arguments are optional: `betas`, `deletion_protection`, `description` and `metadata`. Four attributes are read-only: `archived_at`, `created_at`, `id` and `updated_at`.

The example in the provider's reference page sets just two of these fields, the required `name` and the optional `description`, using sample values:

```terraform
resource "anthropic_beta_memory_store" "example_beta_memory_store" {
  name        = "team-runbooks"
  description = "Runbooks the agent reads before acting and extends with what it learns."
}
```

In this block, `anthropic_beta_memory_store` is the resource type and `example_beta_memory_store` is the label by which the configuration refers to this instance. The store itself is called `team-runbooks`. The other three optional arguments are left out, and none of the read-only attributes appear, because a configuration cannot set them.